**`ffplay` for raw Zoom YUV files**

`ffplay` can play back a raw YUV file of 1920x1080 frames captured with the Zoom Windows Meeting SDK. The command declares the input as `rawvideo`, sets the pixel format to `yuv420p`, gives the frame size as `1920x1080` and the frame rate as 30, and names the file `output.yuv`. The Zoom plugin's raw video capture guide lists it as the way to view the saved frames.

```bash
ffplay -f rawvideo -pixel_format yuv420p -video_size 1920x1080 -framerate 30 output.yuv
```